Cache hits are merged with fresh input in the combined input total that Claude Code gives a status line script. When you want them displayed separately, read the object that splits tokens by category: cache reads (`cache_read_input_tokens`), cache writes (`cache_creation_input_tokens`), input in the current context (`input_tokens`), and generated output (`output_tokens`). That object is `context_window.current_usage`. It's `null` before the conversation's first API response, which the fallback below covers.

```bash
input=$(cat)
echo "$input" | jq -r '.context_window.current_usage.cache_read_input_tokens // 0'
```